Finding where an unusual failure comes from takes less time for Mid-Ohio Food Collective's support staff than it once did, according to Anthropic's case study of the food bank. These staff support FreshTrak, software used at some 2,500 pantries, soup kitchens, shelters and food banks. Their method is to have Claude search FreshTrak's code for the probable cause of the break, and they do this in Claude chat.